A developer of a message broker already has a list of exposed ports and handlers from the first pass of an automated analysis. He asks why the second pass doesn't simply reuse it.

The two passes follow different rules. In the attack-surface-analysis pipeline of the Claude Security plugin for Claude Code, stage 1 inventoried what the default configuration exposes. Stage 2, the Early Reachability Audit, is configuration-independent: it reasons that the operator chooses the configuration and that deployments in the field run all of them.

For that reason the audit treats stage 1's entry points as "leads, not inventory". Claude is told to re-verify every inherited entry point against the code and then extend the list to entry points that exist only under some configuration. A listener in the broker that starts only when an option is set would be added at this stage.